Sealed Safety Data lands in storage the organization owns, the organization's own staff review Safety Cases, and Anthropic retains no prompts or responses from covered requests. Covered requests are Messages API calls in a workspace set up for this arrangement; whatever Claude Platform features keep for their own use remains uncovered. This form of Zero Data Retention (ZDR), open to eligible organizations using Claude's most capable models, goes by the name Enterprise Frontier Safeguards (EFS) and is in beta.